**Why Claude Code pauses before some no-verdict denials**

So that Claude doesn't try an action again instantly, Claude Code waits before delivering some of the auto mode denials that say `gave no verdict`. Such a denial means the server's classifier review returned nothing usable, and its text also informs Claude whether a single retry is worthwhile. Not every one of these denials is preceded by a pause. In an interactive session you can recognize the pause by a countdown in the spinner, and you can interrupt the turn with `Esc`. The spinner's label reads `Auto mode check unavailable`.